Grace administers Claude for an accounting firm on a Team plan. The firm is adopting an expenses plugin that comes with a link to its finance system, and staff ask whether she sets that link up or each of them does.

Both have a part. The link is a bundled MCP connector: a remote server, referenced in the plugin's `.mcp.json`, that gives Claude the finance product's tools. On claude.ai and in Cowork it is listed under **Connectors** on the plugin's page.

On Team and Enterprise plans, setup takes two steps. An Owner first adds the connector for the organization. Members then connect to it with their own account, signing in through the server's OAuth flow.

If Grace holds the Owner role, she adds the connector; otherwise she asks an Owner to do it. Each accountant still connects individually afterward.